**My understanding is that in hookify's `warn-console-log` example, whatever is written under the YAML block is what gets displayed when the rule fires. Is that correct?**

Yes. In that example rule file from the hookify plugin (anthropics/claude-plugins-official repository), the markdown body below the YAML frontmatter, the settings block at the top, is the message shown when the pattern `console\.log\(` matches. The body reads:

```markdown
🔍 **Console.log detected**

You're adding a console.log statement. Please consider:
- Is this for debugging or should it be proper logging?
- Will this ship to production?
- Should this use a logging library instead?
```

Under the heading "Console.log detected", it raises three questions: whether the statement is for debugging or should be proper logging, whether it will ship to production, and whether a logging library should be used instead.